**Questions and answers about Basic Money**

*Who makes Basic Money?*
The Claude marketplace credits the plugin to system operator. The maker's name appears on the listing in lowercase, as "Made by system operator."

*Did Anthropic build it?*
The maker named on the listing is system operator. Anthropic's name appears in a different role, in the "Anthropic verified" mark that the Basic Money entry carries.

*What does the plugin do?*
According to its listing, Basic Money takes statements and turns them into spreadsheets, with each one checked to add up.

*Which statements does it handle?*
Three kinds are named: bank, card and brokerage. Someone who has a bank statement, a card statement and a brokerage statement, and who wants all three as spreadsheets, has a task that matches the listing's description.

*Is conversion the only thing described?*
No. Alongside the move from statement to spreadsheet, the listing says that each one is "checked to add up," so a check on the sums is part of how Basic Money is presented.

*Where is it listed?*
The plugin's page in the Claude marketplace is claude.com/marketplace/plugins/basic-money.